The lead-finder skill is part of Anthropic's Small Business plugin, published in the GitHub repository anthropics/knowledge-work-plugins. It builds prospect lists, meaning lists of companies that a small business owner could contact as potential customers. The skill includes a reference file at `small-business/skills/lead-finder/reference/gotchas.md`, which catalogs the ways such a list goes wrong: "Failure modes that produce a list nobody calls, or worse, one that damages the owner." Each gotcha explains why it matters and contrasts a bad approach with a good one.